Two levels of exit coexist in a TypeScript reader for a Claude Managed Agents (beta) session with dynamic workflow runs: finishing one `case` and stopping the read altogether. An unlabeled `break` covers only the first, so the outer `for await` is given the label `loop`. Before iterating, the client awaits `client.beta.sessions.events.stream(session.id)` to get `stream`, then awaits `client.beta.sessions.events.send(session.id, { events: [...] })` with the task. `openRuns` below is the set of unfinished run IDs.

```typescript
loop: for await (const event of stream) {
  switch (event.type) {
    case "workflow_run.created":
      openRuns.add(event.workflow_run_id);
      break; // next event
    case "session.status_terminated":
      break loop; // stop reading
  }
}
```